A gateway that turns an Amazon Bedrock stream into server-sent events is a frequent reason Claude Code rejects the response for having an unexpected content-type. On Claude Code releases earlier than v2.1.208, the symptom was `API Error: Truncated event message received`, which appeared only once the entire response had been buffered. To repair the misconfiguration, change the gateway so that it leaves two things unaltered: the `Content-Type` header and the response body of `InvokeModelWithResponseStream`.